`expires_in` gives the lifetime in seconds of the new access token in a Claude Platform Linked billing (beta) refresh response, and `refresh_token_expires_in` does the same for the new refresh token. The two have very different ceilings. An access token lasts at most 1 hour. A refresh token lasts at most 1 year counted from the code exchange that linked the customer, and refreshing doesn't extend that limit.